**Claude Code changed a config file by running a shell command. I ran `/rewind` and the file didn't go back. Bug?**

That is expected behavior if Claude never edited that file with its file editing tools in your conversation. Claude Code's checkpoints, the restore points behind `/rewind`, track changes made by those editing tools. A file that only Bash commands changed isn't tracked, so rewinding leaves it exactly as it is. To revert it, use version control, such as Git.

The outcome differs for a file that Claude had already edited with its file editing tools: changes that Bash commands make to such a file afterward are undone by `/rewind`.